Stopping a hostile listing from impersonating the system or filling the context is the design goal behind stripping control and bidirectional characters, removing fake fence markers, defusing imitation conversation turns or tool calls, and capping size. In commerce, sellers, reviewers, and competitors write most of the context, so listings, reviews, policies, seller messages, and stored memory get this treatment and are then enclosed in a fixed-label fence before the model sees them. The prompt adds that fenced text is material to report on, never to act on. Anthropic's September 2, 2026 commerce agents guide routes all backend reads through this one sanitizer.